**A confirmation prompt was sitting in our approval UI, and the call got closed before anyone clicked. What could have done that?**

One common cause is that its script ended. When the Claude Managed Agents server (beta, async tools) ends a script, it closes all of that script's open calls, including ones that wait on you. Cases to check:

* You interrupted the agent.
* The agent ended the script itself.
* The server couldn't resume the script.
* The thread's open scripts exceeded their shared memory limit.
* A rule at the budget cap ended the script.
* An error that ends scripts occurred.
* A stop other than the budget failed a workflow run's thread.

The close appears as a result event with `is_error` set to `true`.